Diego is adding a button to his retail company's internal admin tool that takes a machine identity out of a workspace. He is sketching the form and wonders which inputs the backend must collect.

The Claude API's Delete Service Account Workspace Member endpoint takes two path parameters, both strings. `workspace_id` is the ID of the workspace, and `service_account_id` is the ID of the service account being removed. They fill this path:

```
DELETE /v1/organizations/workspaces/{workspace_id}/service_accounts/{service_account_id}
```

The endpoint also accepts an `anthropic-version` header, an optional string, for example `anthropic-version: 2026-10-21`. Diego's form therefore gets two fields. His backend supplies the credential separately: an OAuth access token with the `org:admin` scope, as Admin API keys are not accepted here.